**The thinking controls worked in my test. Safe to assume they exist wherever we deploy Claude?** *Same model, Claude Fable 5.2, but production runs on a different platform.*

Don't assume that. The opt-in controls for preserved thinking, the check that ties each `thinking` block to the conversation and model that produced it, have availability specific to each platform. Confirm them for the platform that your production integration runs on, using current documentation, since availability facts are snapshots.

Defaults for the mismatch setting also differ by model and by surface, and an unset field can mean that the check is recorded, not applied. Choose `"error"` or `"drop_block"` explicitly. A preserved-thinking migration report states the platform, model and enforcement status in its first section.